**The policy rules behind `workspace_policy_violation`**

`workspace_policy_violation` can answer a Claude Admin API request that sets `inference_data_privacy.safeguards_storage` to type `internal` and `inference_data_privacy.human_review` to type `enabled`, which is the request for detaching an Amazon S3 bucket under Enterprise Frontier Safeguards (EFS, beta). It applies to a workspace that keeps Sealed Safety Data, and either of two organization policy rules causes it: a requirement for customer-owned storage, or a requirement that Anthropic Human Review be off. Update the policy, and only then send the request.